**Decision guide: classifying a financial sponsor**

Financial sponsors are private-equity (PE) and other financial buyers. The buyer-list skill, part of the Investment Banking plugin in Anthropic's anthropics/financial-services repository, sorts them into three types when it lists potential acquirers for a company being sold (the target). These questions follow the skill's definitions.

*Is the sponsor looking for a new platform in the sector?* If so, it is a platform investor, and the criteria are fund size, sector focus and deal size range.

*Does the sponsor have an existing portfolio company that could acquire the target as a bolt-on?* That makes it an add-on buyer. The skill calls for naming the specific portfolio company and the synergy rationale.

*Is the target earlier-stage or high-growth?* Growth equity is the type for such targets, and the preference for a minority or majority position should be noted.

Each sponsor then gets a row in a table with six columns: Sponsor, Fund Size, Sector Focus, Portfolio Overlap, Recent Activity and Priority, the last graded A/B/C.

*How far along is the fund?* The skill advises checking fund vintage and deployment pace, since a fund nearing the end of its investment period may be more motivated.

*Did the sponsor reach Tier 1, the group contacted first?* Contact mapping covers each Tier 1 buyer. It records the key decision maker (CEO, Corp Dev head, Partner), the relationship status (existing relationship, cold outreach, need introduction), known preferences or constraints on size, geography and structure, and the best approach channel.